**Why tool content in a remote session transcript stops at 10000 bytes**

When a remote session transcript from the Compliance API shows tool arguments or tool output cut short with `truncated: true`, a default cap of 10000 bytes may be the cause. The cut is made on a code-point boundary. Tool arguments are governed by the query parameter `tool_use_input_max_bytes`; each text item of tool output is governed by `tool_result_max_bytes`. Raise either one as far as 2147483647, or send `-1` to get the server's maximum. Sending `0` is invalid.

```http
GET /v1/compliance/apps/sessions/remote/{claude_remote_session_id}/messages?tool_result_max_bytes=50000
```